Students get ready-made wording for two tasks on a tiered math worksheet: stating what they know about a problem, and explaining how they solved it. For the first, the frame is "I know ____ and ____. The part I don't know is ____." For the second, it is "My strategy was ______ because ______." These two fill-in sentences are the sentence supports listed in the math worksheet outline of Anthropic's `k12-lesson-differentiation` skill.